**Law Student Plugin (claude-for-legal)**

The Law Student Plugin is part of Anthropic's claude-for-legal GitHub repository and serves law students from 1L (the first year of law school) through bar prep. Its README sums up the approach as "Learning mode, not answer mode." The plugin covers Socratic drilling, case briefing, outline building, flashcards, grading of essays in the IRAC legal-analysis format, cold-call prep, writing feedback, and exam forecasting based on a professor's past exams.